Zoom Rooms Background Image Library Folders have their own set of granular OAuth scopes, built on the `background_library_folder` resource, according to the Zoom plugin's granular scopes reference. In the order shown below, the scopes are for getting or listing folders, adding a folder, updating a folder and deleting a folder.

```
zoom_rooms:read:background_library_folder:admin
zoom_rooms:write:background_library_folder:admin
zoom_rooms:update:background_library_folder:admin
zoom_rooms:delete:background_library_folder:admin
```